`status: "running"` on the answer to a tool call puts that call outside the reach of tool result clearing (`clear_tool_uses_20250919`) in the Claude API. The strategy has five configuration options: `trigger`, `keep`, `clear_at_least`, `exclude_tools` and `clear_tool_inputs`. None of them clears a tool call that the application answered with that status, and none clears the call's results. Tool result clearing is part of context editing, a beta feature enabled with the `context-management-2025-06-27` header.